# Worked example: building on the Claude API with Claude Code 2.1.349

Priya has a Max plan and is writing a service that calls the Claude API. She works in an interactive, sandboxed terminal session of Claude Code 2.1.349, the version released on December 16, 2026.

**Looking up the API.** Her plan and session type qualify for Claude Platform, the built-in plugin that this release added for Pro, Max and Ultra in interactive terminal sessions. It searches the Claude API docs as she builds. She leaves it on, knowing that `/plugin` is where to turn it off.

**Choosing a search model.** The release also introduced an environment variable that selects the model that runs web searches and summarizes the results. With her choice stored in `SEARCH_MODEL`, she starts Claude Code like this:

```bash
export CLAUDE_CODE_WEB_SEARCH_MODEL="$SEARCH_MODEL"
claude
```

**Reaching a new site.** Claude runs a command against a site she has never allowed. Under the network prompt that 2.1.349 introduced, the command fails straight away and a card appears after the turn. She needs the site only for this session, so she presses `Ctrl+X O`, and Claude retries. Pressing `Ctrl+X Y` would have allowed it always.

**Signing in mid-task.** One of her MCP servers, which supply tools to Claude, asks for authentication during a tool call. The sign-in prompt added in this version appears, as it would for a claude.ai connector.

**Listening for events.** Finally she considers subscribing to events from that server. Version 2.1.349 added MCP event subscriptions as a beta on Pro, Max and Ultra. The beta was opt-in, so she has to choose to join it.